Hoping to rerun a long database script that Claude Code passed to a tool last month, a developer at a weather forecasting company copies it from an exported conversation. The script stops partway through, and so does the output below it.

Compliance API session transcripts, for Claude Enterprise organizations, are shortened by default. Each tool input is cut at 10,000 bytes, and each text entry in a tool result is cut at 10,000 bytes as well. Up to about 1 MiB is available on request, and these limits are identical for local sessions (users' machines) and remote sessions (the cloud).

Switching to OpenTelemetry logging for Cowork and Claude Code would not restore the script. It carries only truncated summaries of tool inputs, and for results it has metadata such as size and success. Claude Code can additionally capture result content there, through an optional, size-capped setting.